To get a morning summary, a school administrator named Gwen has been pasting emails and calendar entries into Claude Cowork by hand. It takes longer than reading them herself, and she forgets items. She would like Claude to look at those tools on its own, while she decides what it can reach.

Connectors solve this. Claude is more powerful when it works directly with a person's systems, and in Claude Cowork the user adds one connector for each tool that Claude should use. If Gwen wants her briefing built from Calendar, Slack and Gmail, she adds a connector for each of the three. She controls permissions and access, so the choice of which tools Claude works with for the daily briefing stays with her.